# How to build a text formatting tool in Ruby for Claude

Three pieces make up a working tool in the Ruby SDK: an input model, a tool class, and the tool runner. The runner is a beta helper that executes your tool when Claude calls it and continues the conversation with the result.

**1. Declare the parameters.** Subclass `Anthropic::BaseModel`. Each line starts with `required` or `optional`, followed by the field name, its type and a `doc:` description. `Anthropic::InputSchema::EnumOf` restricts a field to listed values.

```ruby
require "anthropic"

class RepeatTextInput < Anthropic::BaseModel
  required :text, String, doc: "Text to repeat"
  required :copies, Integer, doc: "How many copies"
  optional :style, Anthropic::InputSchema::EnumOf["plain", "upper"],
           doc: "Letter case"
end
```

**2. Write the tool.** Subclass `Anthropic::BaseTool`, describe it with `doc`, point `input_schema` at the model, and put the logic in `call(input)`. No JSON schema is written by hand, since the SDK converts these declarations automatically.

```ruby
class RepeatText < Anthropic::BaseTool
  doc "Repeat a piece of text"
  input_schema RepeatTextInput

  def call(input)
    JSON.generate({result: input.text * input.copies, copies: input.copies})
  end
end
```

Fields arrive as methods, such as `input.text`. The method returns a string, which is why the hash passes through `JSON.generate`. A numeric result would end in `.to_s`.

**3. Run it.** Pass an instance of the tool, created with `.new`, and walk the replies with `each_message`.

```ruby
client = Anthropic::Client.new

runner = client.beta.messages.tool_runner(
  model: Anthropic::Model::CLAUDE_OPUS_5_6,
  max_tokens: 1024,
  tools: [RepeatText.new],
  messages: [{role: "user", content: "Repeat 'ab' 4 times."}]
)

runner.each_message do |message|
  message.content.each do |block|
    puts block.text if block.is_a?(Anthropic::Beta::BetaTextBlock)
  end
end
```

The `is_a?` test prints only text blocks and skips the rest of each message's content.